# Old shortcuts to move, new ones to write

Nadia has a dozen Markdown shortcuts in `.claude/commands/` that she wants to bundle into a Claude Code plugin. She also plans a new one that needs a template file beside it, and she is unsure where each should live.

The existing files are commands. A command is a single Markdown file the user runs by name, such as `/my-plugin:about`. The plugin's `commands/` folder is the place for files being moved over from `.claude/commands/`, so her dozen go there.

Commands are the older format, however, and skills supersede them for new work. A skill is a `SKILL.md` file in its own directory under `skills/`. It runs by name the same way a command does, and it can also carry supporting files in its directory. Nadia writes the new shortcut as a skill and stores the template next to its `SKILL.md`.